A developer at a meal-planning startup creates a new workspace for a recipe assistant, sends a few Messages API requests, and sees nothing in the team's monitoring dashboard. Other projects show up fine.

The Claude API exports OpenTelemetry spans, records of each model request and each tool use it runs, only to a *destination*: a setting that gives the API an observability platform's OTLP endpoint and how to authenticate with it. When no API spans appear, the first check is coverage. The workspace that made the requests needs a destination that is enabled and that covers it.

If the developer has just added the recipe workspace to a destination, a short wait comes next. Spans from a newly covered workspace can take up to a minute to arrive, so an empty dashboard in that first minute doesn't show a fault.